**Batch requests with large `max_tokens` fail even with the extended output header**

*Our batch jobs send `output-300k-2026-03-24` to get longer outputs. I assumed that header works across Sonnet models, but my Claude Sonnet 5.6 requests error out.*

Extended batch output isn't available on Claude Sonnet 5.6. The `output-300k-2026-03-24` beta header raises the output limit for batch requests on Claude Sonnet 5.5, but it has no effect on Claude Sonnet 5.6. The standard limit applies there, and a request whose `max_tokens` exceeds it returns an error. Lower the value so that batch output stays within the standard limit. In the Java and PHP SDKs the parameter is `maxTokens`, and in C# and Go it is `MaxTokens`.